**Q: I'm new to Managed Agents. A deployment I pulled with Terraform has a number called `max_iterations`. What does it count, and how high can it go?**

It counts eval→revision cycles, meaning rounds of evaluation followed by revision, that are allowed before giving up. In the `anthropic_beta_deployments` data source of the Anthropic Terraform provider, the full path is `items.initial_events.user_define_outcome.max_iterations`, and its type is Number. The default is 3 and the maximum is 20.

The field lives on the `user_define_outcome` event, next to `description` (what the agent should produce) and `rubric` (how to grade the outcome). It is read-only in this data source, so Terraform reports the value for each listed deployment and does not accept one there.